**Credential kind** is a field in the **Foundry credentials** card of Claude Desktop on 3P's in-app configuration window, and its value matches the authentication approach chosen for Microsoft Foundry. **Static API key** goes with the API-key approach. **Interactive sign-in** goes with in-app Entra ID sign-in. **Helper script** goes with a credential helper, which is an executable that prints the credential to stdout at runtime.